**I've built pipelines where my code calls a model at fixed points. As I understand it, Anthropic would call that a workflow and not an agent. Correct?**

Correct. Anthropic's guide "Building Effective AI Agents" draws the line at who controls the process. In a traditional workflow, predefined code paths orchestrate the AI interactions, which is what a pipeline with fixed model calls does. An agent, by contrast, keeps dynamic control over its own decision-making processes. It adapts as it goes, based on environmental feedback and on intermediate results. A system in which code has already settled the sequence therefore falls on the workflow side of the guide's distinction.